Changing only the model isn't enough when an application calls Claude through a regional endpoint on Google Cloud and upgrades to Claude Sonnet 5.6, for instance from Claude Sonnet 4.5 or Claude Haiku 4.5. On Claude Models on Google Cloud (Google managed), that kind of endpoint doesn't serve the model. Point the application at a multi-region endpoint or a global endpoint instead.